**Rewinding a turn to a request whose token is still live**

Consider a Claude turn made of three requests, where the third response ends unfinished without a usable token. The second request was a resuming request, so it can be sent once more, carrying its own token and blocks, while the later responses are thrown away. This succeeds only as long as that token hasn't expired. Be ready for server tools to execute again. Resumable Messages, a Claude Platform beta, calls this option Retry.